**Q: What exactly do I lose if a long Claude API conversation changes models halfway through?**

Two things. First, the prompt cache starts cold, so the cached prefix that the conversation had built up no longer saves you money on the new model. Second, where the new model cannot read the old model's thinking blocks (the reasoning produced on earlier turns), the conversation runs on without that reasoning.

Make the switch between conversations: let the current one finish on its model and start the next on the new one. The same costs apply to any multi-model design that routes a single conversation between Claude models, so include them when you price such an architecture.